**Which issuer URL do I register for Microsoft Entra in Anthropic's Workload Identity Federation? I assumed `login.microsoftonline.com` always works, since it's the same tenant.**

Having the right tenant is not enough. The federation issuer's `issuer_url` has to be an exact match for the `iss` claim in your token, and that claim depends on the token version:

- v2.0 token: `https://login.microsoftonline.com/<TENANT_ID>/v2.0`
- v1.0 token: `https://sts.windows.net/<TENANT_ID>/`

Decode a token and register the URL precisely as `iss` carries it. Key lookup is unaffected by the choice: both URLs share one JWKS (the set of signing keys), so discovery mode, `"jwks": { "type": "discovery" }`, works with either issuer URL.